**Q: We already have zero data retention for Claude Code. That carries over to the Claude Science desktop app, doesn't it?**

It doesn't. A Claude Code zero-data-retention arrangement covers Claude Code sessions, not Claude Science, and zero data retention isn't available for the Claude Science desktop app at all.

For Team and Enterprise organizations, the requests that the app sends to Claude are kept as model-call logs under Anthropic's commercial data retention policy. That policy includes longer retention for content flagged by automated trust and safety systems or required by law. Requests to models designated Covered Models are retained for 30 days.

Access to the standalone app ended on December 16, 2026 (January 8, 2027 for Enterprise).